**I maintain a Claude Code plugin that ships a subagent. Right now I test delegation by typing prompts one by one and watching whether Claude picks it. Is there something more systematic?**

Use `claude plugin eval`. It applies when the subagent ships in a plugin, as yours does, and it lets you measure how reliably Claude delegates to that subagent over a set of realistic prompts rather than trying them individually by hand.

The command runs every prompt two ways, once with the plugin and once without it, and then scores the results. Since Claude's automatic delegation draws on the request, the current context and the subagent's `description` field, the description is the piece of your subagent to look at if delegation turns out to be unreliable.